The table structure guidelines of the pitch-deck skill, from the Pitch Agent plugin in Anthropic's financial-services GitHub repository, set alignment and width rules for tables Claude builds in PowerPoint. Text columns are left-aligned in both header and content. Numeric columns are right-aligned or center-aligned, with the header matching the alignment of the content below it. Every table must be an actual table object and should fill the full width of the area designated for it.